The `tools` list in the April 2024 Claude Cookbook recipe "Extracting structured JSON using Claude and tool use" holds each extraction tool as a Python dictionary with three keys: `name`, `description` and `input_schema`. The schema has `"type": "object"`, a `properties` map that gives every field a `type` and usually a `description`, and a `required` list of field names. This shortened version of the recipe's summary tool keeps only one field:

```python
tools = [
    {
        "name": "print_summary",
        "description": "Prints a summary of the article.",
        "input_schema": {
            "type": "object",
            "properties": {
                "author": {"type": "string", "description": "Name of the article author"},
            },
            "required": ["author"],
        },
    }
]
```